**Can I read the instructions Claude Sonnet 5.5 gets in the Claude app?**

*I'm curious what Anthropic tells Sonnet 5.5 before my first message when I chat with it on claude.ai. I assumed that's kept secret. Is it?*

It's public. Anthropic publishes the system prompt that Claude Sonnet 5.5 uses on claude.ai and in the Claude apps, and it sits in the Claude Platform release notes. "System prompt" is the name for the set of instructions you're describing. The Claude Sonnet 5.5 entry is here:

https://platform.claude.com/docs/en/release-notes/system-prompts/claude-sonnet-5-5

Keep its scope in mind as you read: that page shows the prompt Claude Sonnet 5.5 runs with on claude.ai and the Claude apps.